Teams responsible for AI governance get a suggested watch set that spans several jurisdictions. At the US federal level it uses NIST Cybersecurity RSS and the Federal Register, filtered to FTC, HHS, NIST and Commerce; California contributes its AG (ADMT) and CPPA. The EU Commission Press Corner, EDPB, the OECD AI Observatory and the Council of Europe extend it abroad, and IAPP, FPF and Artificial Lawyer supply secondary commentary. That list is the AI governance starter pack in the catalog for reg-feed-watcher, a skill in Anthropic's claude-for-legal regulatory-legal plugin.